**I'm new to Claude Code hooks. If my working tree is completely clean, does the `validate-commit.sh` script from the example `code-quality` plugin still run the linters?**

No, it stops early. The script, part of the standard example in Anthropic's plugin-dev plugin-structure skill, begins with `set -e` and then tests whether `git status -s` produces any output. Empty output means there are no uncommitted changes, so it prints a JSON message and exits with status 0 before any linter starts:

```bash
set -e

# Check if there are any uncommitted changes
if [[ -z $(git status -s) ]]; then
  echo '{"systemMessage": "No changes to validate. Task complete."}'
  exit 0
fi
```